Writing the help article "How do I disconnect my Claude account?" for a pet-sitting app, a developer needs to list who can break the link and whether it can be restored.

The link is a sign-in connection, part of signing in with Claude, and ending it is called unlinking. There are three routes. The app can send the user's newest refresh token to the revocation endpoint, `https://auth.claude.com/v1/oauth/revoke`. The developer can unlink in the Claude Console. The pet owner can unlink on claude.ai, in **Settings > Account** under **External apps you signed in to with Claude**.

The article should warn that no route can be undone. To link again, the owner signs in and approves offline access, which lets the app keep its access, and that makes a new connection. Signing in with Claude is a Beta Service that can change and might not be suitable for production use.